**Q: I'm brand new to Railway and don't even have a project there yet. Is the Railway plugin for Claude Code useful from day one, or only once something is already live?**

It is meant for both stages. The plugin's marketplace listing describes it as providing a comprehensive skill for the full Railway lifecycle. The range that the listing gives starts with creating projects and provisioning databases, and continues through deploying code, configuring environments and debugging production issues. Someone with nothing on Railway yet can begin with project creation and a database, then move on to a deployment. Someone with a live app can use the same plugin in Claude Code to debug a production problem.